The IT team at a property management firm handed a developer the string `smtp.example.com:587` for outgoing mail. He is connecting the server that runs the firm's tenant-request agents, and he is about to paste the whole string into one field.

In self-hosted Claude Managed Agents, that field is `mail.host` (environment variable `CMA_MAIL__HOST`). It names the SMTP server that carries risk detection alerts, the emails about high-risk sessions and paused agents. The value is a hostname or an IP address with no port attached:

```yaml
mail:
  host: smtp.example.com
  from: cma-server@example.com
  recipients:
    - alerts@example.com
```

The port has a separate setting, `mail.port`, whose default is `587`, so he can drop the suffix.

He also needs to check the certificate, because the SMTP server's certificate must match the value in `mail.host`. If it matches `smtp.example.com` but not the machine's IP address, he should use the name.